**Spotting duplicate Zoom webhook deliveries**

Event ID or timestamp, plus identifiers found in the payload, is what a Zoom webhook handler can use to tell that a retried delivery repeats an event already received. The Common Issues guide in the partner-built Zoom plugin for Claude (Anthropic's knowledge-work-plugins repository) words it as "dedupe by event ID/timestamp + payload identifiers". Deduplicating this way makes the handler idempotent, meaning that repeated deliveries of one event have the same effect as a single delivery.